Two teams at a satellite-imagery reseller work on separate schedules. One manages the Google Cloud cluster where agent sandboxes run, and the other now wants the agent software back on 0.16.x. The second team needs one answer from the first: which version is the cluster on today?

Self-hosted Claude Managed Agents sets a condition for sandboxes that run on Google Kubernetes Engine (GKE). Return to 0.16.x or earlier only if the cluster is still on GKE 1.35. If the cluster team has moved off that version, this rollback target is out.

Switching methods doesn't get around it. The condition applies to a redeploy, where the old release runs on the migrated database, and equally to a restore, where the database backup is brought back. A redeploy of 0.16.x or earlier can also make sessions that the new release served fail or end and lose their `/workspace` files.